# Administrator briefing: October 2026 availability by plan and platform

Several Claude additions from October 2026 apply only to certain plans or cloud platforms. Find the heading that matches your organization.

## Claude Enterprise organizations

The Compliance API returns more content, all of it in beta. From October 8, its chat endpoints include chats from the unified Claude experience, using the Compliance Access Key you already hold. From October 15, `GET /v1/compliance/organizations/{org_uuid}/user_preferences` returns two kinds of saved text for each member: **Instructions for Claude** from claude.ai and **Global instructions** from Cowork. That endpoint also takes the existing key and calls for the `read:compliance_user_data` scope.

Compliance API users can also download Claude Docs documents as Word files, a beta capability added on October 8.

## Claude Max, Ultra, and Team plans

Monthly API credits have been part of these three plans since October 7. Let developers on these plans know that the credits exist and can be claimed.

## Claude Platform on AWS

Scheduled deployments, a Claude Managed Agents feature, became available on this platform on October 14.

## Claude in Microsoft Foundry

Fast mode for Claude Opus 5.5 arrived on October 15. The availability covers deployments hosted on Azure.

## Summary

| Addition | Who or where | Date in 2026 |
|---|---|---|
| Monthly API credits | Max, Ultra, Team plans | October 7 |
| Unified Claude experience chats (beta) | Claude Enterprise | October 8 |
| Scheduled deployments | Claude Platform on AWS | October 14 |
| User preferences endpoint (beta) | Claude Enterprise | October 15 |
| Fast mode for Claude Opus 5.5 | Foundry deployments hosted on Azure | October 15 |